The `--chrome` flag starts a Claude Code CLI session with Chrome connected through the Claude in Chrome extension. Run it in your shell:

```bash
claude --chrome
```

The first time you launch with Chrome, Claude Code displays a one-time dialog that introduces the integration and explains how site permissions work. Press Enter to continue. The flag doesn't turn Chrome on for organizations that have Zero Data Retention (ZDR) enabled for Claude Code.